**Three requests against a 1,150-entry Claude Tag list**

A Bundle's write access list grew to 1,150 entries in claude.ai. Returning it unchanged is allowed, and so is cutting it to 1,100. Cutting it to 1,100 while adding a repository is refused, because a list you add to must end the request at 1,000 distinct entries or fewer, counting each `owner/*` as one. The refusal is `400` with `repository_limit_exceeded`, from Update Bundle Repositories in the Claude Tag API, which is in beta and offered to Claude Enterprise organizations only.